A landscaper hears about an AI package for owners at a trade breakfast and asks two questions before trying it: what is it, and has anyone else actually used it?

The package is Claude for Small Business. Anthropic launched it in May as a set of connectors and ready-to-run workflows that put Claude inside the tools owners depend on. The connectors link Claude to an owner's existing software, and the workflows come prepared for tasks such as a weekly brief or a proposal. On the second question, Anthropic gave a figure when it announced the release with new workflows and integrations: by that point, Claude for Small Business had been installed more than 900,000 times since the May launch.